**Who leads MCP's infra working group? Is it all Anthropic people?**

Not entirely. The Model Context Protocol (MCP) Infrastructure Working Group has three initial Leads, two from Anthropic and one from Bloomberg. David Soria Parra, also known as DSP, is at Anthropic and uses two GitHub accounts, @dsp and @dsp-ant. Den Delimarsky is at Anthropic too and is @localden on GitHub. Sambhav Kothari is at Bloomberg, with the GitHub handle @sambhav. The charter lists the term of all three as "Initial", and the group will record additional members and their participation levels as they join.